**Q: Do I need to create a new agent for every run?**

I'm new to Claude Managed Agents. My Rust program calls `client.beta().agents().create(...)` each time it starts, since I figured an agent goes away when the process exits.

**A:** The agent outlives your process. In Managed Agents (beta), agents are persistent, so the pattern is to create one a single time and refer to it by ID from then on. The create call returns that ID in the `id` field. Later runs pass the saved value when they start a session:

```rust
use anthropic::types::beta::sessions::SessionCreateParams;

let params = SessionCreateParams::builder()
    .agent(&agent_id)
    .environment_id(&environment_id)
    .build();
let session = client.beta().sessions().create(params).await?;
```

Both `agent_id` and `environment_id` here are IDs you stored earlier.